**A failing test that expects no page text**

The test suite for a used-car research agent asserts that no fetch result block ever appears in a response, because the tool is defined like this:

```json
{"type": "web_fetch_20260318", "name": "web_fetch", "response_inclusion": "excluded"}
```

The test fails on some runs, and the assertion is what needs fixing. On Claude's web fetch tool, `"excluded"` (which requires `web_fetch_20260318` or later) drops only results that a completed code execution call consumed in the same response. The Claude API always returns two kinds of result in full: those from direct web fetch calls, and those from code execution calls that paused before completing.

They are returned so the developer can send them back in the next request. The agent's code should accept these blocks and include them in the follow-up request, and the test should allow for them.